Whether Claude can change a cloud file or only find and read it depends on which connector is in use in Claude Cowork. Creating, sharing, moving and trashing files is possible through Google Drive. Creating and updating files is possible through M365 (Microsoft 365) when the account has its write tools on. Some other connectors are read-and-search only. A user who wants to be sure should read the connector's description at the time of enabling it.